**Code review: is printing `reason` as the scan's finding safe?**

*A pull request against our Claude Plugins API client logs "scanner flagged:" followed by `content_scan.reason` whenever it's set. It looks fine to me. Am I missing something?*

You are, because the meaning of `reason` depends on `status`. When `status` is `errored`, the `content_scan` object has no `assessment`, and `reason` explains why the scan produced no result. It is not a concern about the plugin's content. Ask for a `status` check before anything else, as in this Python sketch, where `scan` is the parsed `content_scan` object:

```python
if scan["status"] == "errored":
    print("Scan produced no result:", scan["reason"])
elif scan["status"] == "processing":
    print("Check again later")
```

The "flagged" wording fits a `completed` scan whose result is `fail`, where `reason` names the main concern.